A senior patent prosecutor is skeptical of AI demos. Her test for any associate is simple: can they spot one small claim detail deep in a stack of old patents, and can they answer an examiner who says an invention is obvious? She wants to know whether any AI vendor checks for that.

Solve Intelligence did, in the evaluation it used to choose a model, as Anthropic's case study describes. Claude had to locate a single claim limitation buried in hundreds of pages of earlier patents. It also had to build a response to a 103 rejection, the patent examiner's objection that an invention is obvious. These were real patent tasks with known answers, and a model earned its place in Solve Intelligence's product only by getting them right.